**Q: Big tool catalog, Claude API. When tool search finds a tool, doesn't it get inserted into the cached tool list and bust everything?**

It doesn't go into the prefix. Tools marked with `defer_loading` are left out of the system-prompt prefix from the start. When the model discovers one through the tool search tool, its definition is appended inline to the conversation history as a `tool_reference` block. The cached prefix stays untouched, so prompt caching is preserved.

Your worry would apply to modifying tool definitions directly, which invalidates the entire cache: tools, system and messages. With tool search, you begin with a small cached set of always-loaded tools, defer the rest of the catalog, let the model load what it needs on demand, and keep the same cache hit on every turn.